**Permission mode** in unified Claude (chat and Claude Cowork in one conversation) covers the entire conversation, and you can switch between **Auto** and **Manual** at any time. The starting mode for a new conversation depends on your earlier choice. When Manual was your last selection in a given browser or app, new conversations in that browser or app continue to begin in Manual. When you haven't picked a mode, they begin in the default, which can be Auto on Pro, Max, Ultra, and Team plans.